# Decision guide: can several executors share one advisor model?

With the Claude API advisor tool (beta `advisor-tool-2026-03-01`), each request pairs an executor (its top-level `model`) with an advisor (the tool's `model`), and an invalid pair returns a 400. A team running several executors may want one tool definition for all of them. The strictest executor decides whether that works.

**Does any route run `claude-fable-5-2` or `claude-mythos-5-2`?** Then the shared advisor must be `claude-mythos-5-2` or `claude-fable-5-2`. These executors answer any other choice with a 400, even `claude-fable-5-1` or `claude-mythos-5-1`.

**Otherwise, is your strictest executor `claude-opus-5-6`, `claude-sonnet-5-6`, `claude-opus-5-5`, `claude-opus-5`, `claude-fable-5` or `claude-mythos-5`?** Nine advisors serve all six: `claude-mythos-5-2`, `claude-fable-5-2`, `claude-mythos-5-1`, `claude-fable-5-1`, `claude-mythos-5`, `claude-fable-5`, `claude-opus-5-6`, `claude-opus-5-5` and `claude-opus-5`. Among those six executors, `claude-sonnet-5-6` as advisor works only for a `claude-sonnet-5-6` executor.

**Is your strictest executor `claude-opus-4-6`?** It takes those nine and seven more: `claude-sonnet-5-6`, `claude-opus-4-8`, `claude-opus-4-7`, `claude-opus-4-6`, `claude-sonnet-5-5`, `claude-sonnet-5` and `claude-haiku-5-5`.

**Do you run only `claude-haiku-4-5` and `claude-sonnet-4-6`?** They have the widest choice: all sixteen advisors that `claude-opus-4-6` takes, plus `claude-sonnet-4-6`.

Three sample fleets show the result:

| Executors in use | One advisor that fits all |
|---|---|
| `claude-haiku-4-5`, `claude-opus-4-6` | `claude-opus-4-8` |
| `claude-sonnet-4-6`, `claude-opus-5` | `claude-opus-5-5` |
| `claude-haiku-4-5`, `claude-opus-5`, `claude-fable-5-2` | `claude-fable-5-2` |

For the third fleet, the shared definition is:

```json
{
  "type": "advisor_20260301",
  "name": "advisor",
  "model": "claude-fable-5-2"
}
```